Build-phase hooks, the deterministic guardrails that run while Claude implements a change, should be fast and scoped to the file that changed, according to Anthropic's AI-native SDLC playbook. The reason is that a hook runs on each action that matches it. Heavier checks such as the full test suite belong at the commit or the PR. A hook that asks a human for approval belongs with the gates in Stage 5: Deploy, because an approval prompt during the build puts a person back on the critical path of all the sessions running in parallel.